Creating a hook without writing code or touching a complex `hooks.json` file comes down to describing the behavior in plain words:

```
/hookify Don't use console.log in TypeScript files
```

The result is a lightweight markdown configuration file in two parts. At the top, YAML frontmatter holds the patterns being watched, and below it the body text supplies the message that appears on a match. This format and the `/hookify` command belong to hookify, Anthropic's plugin in the claude-plugins-official repository.